**Q: Which types of investment firm get their own Claude starting points in Anthropic's "The AI Investment Firm"?**

Nine kinds of firm are covered on the guide's "Key implementations by strategy" page:

1. Fundamental long/short and multi-manager
2. Quantitative and systematic
3. Market making and high-frequency trading
4. Digital assets
5. Event contracts
6. Private equity
7. Private credit
8. Venture and growth
9. Wealth management and financial advisors

For each one, Anthropic names where to start with Claude and which processes are distinctive to that kind of firm. Private equity and private credit have separate entries, and digital assets and event contracts are each listed as strategies in their own right.